For a shift-planning helper at a bakery, Arjun wants Claude to be able to check the clock. He has a Python function, `get_current_datetime(date_format="%Y-%m-%d %H:%M:%S")`, that returns the current date and time as formatted text, and he needs a full description of it to use with the Claude API.

That description is a tool schema, which tells Claude what arguments the function expects and how to use it. It has a `name`, a `description`, and an `input_schema` written in JSON Schema. The single argument is a string with its own description and a default, and the `required` list is empty:

```python
get_current_datetime_schema = {
    "name": "get_current_datetime",
    "description": "Returns the current date and time formatted according to the specified format",
    "input_schema": {
        "type": "object",
        "properties": {
            "date_format": {
                "type": "string",
                "description": "A string specifying the format of the returned datetime. Uses Python's strftime format codes.",
                "default": "%Y-%m-%d %H:%M:%S"
            }
        },
        "required": []
    }
}
```